**A response to throw away, calls included**

Even if some tool calls in it look usable, one kind of Claude API response belongs in the bin with nothing executed. It comes up in rare cases on models later than Claude 5.5, after a call under strict tool use (`strict: true`) has input that violates the schema or refers to a client tool the request never supplied. You identify it by its stop reason, which is `schema_enforcement_failed` rather than `tool_use`.